A network administrator at an insurer sends all Model Context Protocol (MCP) traffic through an API gateway and a reverse proxy. He used to worry about keeping each client pinned to one backend. Now his tickets are about lost headers and permissions that do not survive the hop through the proxy.

The MCP Enterprise Interest Group documents these deployments, where MCP traffic routes through API gateways, load balancers, reverse proxies and security proxies. MCP moved to a stateless protocol core in the 2026-07-28 release, so the group's focus shifts away from session affinity, the pinning he used to manage. It looks instead at gaps that persist in a stateless model: header and context propagation, authorization handoff across proxies, and policy enforcement at the gateway. His tickets match the first two, and he can share them as deployment experience.